A cloud engineer put a proxy between Claude Code and Amazon Bedrock, and configured it to stamp one uniform media type on all streamed replies. Requests through the Bedrock route now fail.

The `content-type` response header has to match the API format the gateway exposes to Claude Code:

| Response format | `content-type` to return |
| :- | :- |
| Anthropic Messages, streamed | `text/event-stream` |
| Amazon Bedrock | `application/vnd.amazon.eventstream` |

On Amazon Bedrock-format responses the value must arrive unmodified, because any other type fails the request. His fix is to remove the override on that route so `application/vnd.amazon.eventstream` reaches the client intact. If he later adds a route in the Anthropic Messages format, its streamed responses should carry `text/event-stream`.